Validating a VAT ID, an address, an email address or a phone number is something Claude can do through one document management plugin in the Claude marketplace. That plugin also gives Claude overviews covering audit findings, finances, due dates and document volumes, along with personal data redaction and the ability to merge, compress, convert and translate PDFs. PaperOffice is the plugin whose listing names all of these tasks.